A month ago, Dev, who owns a bicycle repair shop, spent a while explaining to Claude what he wanted in a report on his shop's numbers. Today he wants the same report again and has no patience for answering every question a second time.

The report-builder skill in Anthropic's small-business plugin is written to avoid this. It tells Claude to read `saved_reports.md`, its file of report definitions the owner has already built, before asking any questions. The file states the reason directly: re-interviewing someone about a report they defined last month is "the fastest way to make this skill feel broken." For Dev, the order matters. Claude is to look for his existing definition first, and only a request that matches nothing saved is treated as a new report.